`max_turns` and `max_budget_usd` bound a run in the Python Claude Agent SDK: the first caps the agentic loop and the second caps spend. Exceeding either ends the run with a terminal error result, `error_max_turns` or `error_max_budget_usd`, which the SDK raises as a `ResultError`. That typed exception arrived in `claude-agent-sdk` 0.2.140. The budget is not a hard ceiling, since the run stops once spend has already passed it and a cycle can finish over the cap.

```python
from claude_agent_sdk import ClaudeAgentOptions, ResultError

options = ClaudeAgentOptions(max_turns=20, max_budget_usd=0.25)
```